**What should be on the folder list before I flip the configuration?**

*I'm new to admin work on Claude Desktop and about to migrate us to Claude Enterprise. What needs to be in `allowedWorkspaceFolders`? Can I just list everyone's home folder?*

Don't list a home folder. Cover the folders where people keep their work, including the Claude files folder: `~/Claude` by default, or `~/Documents/Claude` on older installs. In Claude (third-party), the app on your cloud provider, it appears under **Storage folder** in **Settings > Desktop app**. Leave it off and sessions open without the project folders inside it.

Watch environment variables too. If your sole entry uses one, such as `%OneDriveCommercial%`, and it's unset when Claude starts, Claude permits no folder and the migration counts every folder as unlisted.